Where is the master switch? A developer at a music licensing agency can flip Claude off channel by channel from a script, but she wants the one setting that all Slack channels fall back to.

In Claude Tag, that organization-wide default is called **Enable Claude Tag in Slack**. An organization owner changes it in claude.ai, on the **Slack** page of Claude Tag settings at https://claude.ai/admin-settings/claude-tag/channels/slack. If Claude Tag read-only mode is on, the owner turns that mode off first and then turns off the default. Before she asks, she should turn Claude on in the agency's approved channels with the Claude Tag API (beta, Claude Enterprise organizations only), because switching the default off also turns Claude off in channels that are in use.